**A few minutes, or until approval: how soon outsiders can sign in**

How quickly outsiders gain access after you open your sign-in-with-Claude OAuth app (beta) depends on Anthropic's approval. An approved app admits anyone after a few minutes. An unapproved one admits only test users until Anthropic approves it, and your own members who aren't test users lose sign-in, though up to 10 can stay if the same save adds them as test users. Opening the app addresses the "Can't sign in to" message that people outside your Claude Console organization see on Claude's approval page while **Who can link** is limited to your organization.